The **Connection** page of the Enterprise Admin Console is where Claude Desktop 3P configuration begins. Sign in at claude.ai, switch to the new organization, and open **Organization settings > Desktop 3P > Connection**. Choose the inference provider and how users authenticate to it, then click **Save changes**. An existing configuration file can be imported instead. The other settings pages can be saved only after a connection is saved.